**Q: The index URL in a state's config is dead too, so I can't even reach the Medicaid manual's landing page. How do I find it again for the fraud-detection skill?**

Run a web search for `<state> Medicaid provider manual`. That is the advice in REFERENCE-DATA.md of the fraud-detection skill in Anthropic's anthropics/healthcare repository. The reason it gives is that the agency's domain is stable even when paths move. Its examples of such domains are health.ny.gov, tmhp.com, ahca.myflorida.com, mmis.georgia.gov and hca.wa.gov. The full re-discovery procedure is written up in `CRAWL.md`. When you have the working links, update `state-policy/<st>.json` in place with the new `docs[].url` and a bumped `lastVerified`.